**After I fixed the first host, some tool calls through our MCP tunnel work and some fail. Compose, several hosts, certificate supplied by us. Ideas?**

Look at `.env` on the added hosts. In a Docker Compose install of a Claude Enterprise MCP tunnel, an added host with a wrong `TUNNEL_DOMAIN` or `TUNNEL_ID` still takes calls and fails them.

With your own server certificate, setup doesn't run, and you handle each host directly. Correct `.env` on every added host that has a wrong value. Where the ID is new, also store a connect token on that host. Then apply the change on each host whose `.env` or token changed, one at a time. Before that, check each host's certificate names against the correct domain and renew the certificate if a check fails.